A food bank's director needs to get quarterly donation figures to eight board members, none of whom will install anything. One of them asks whether the numbers will keep refreshing as new gifts arrive.

Dashboards made with the `/build-dashboard` command, from the data plugin in Anthropic's knowledge-work-plugins repository, are fully self-contained HTML files. The director can share one with anyone by sending the file. It opens directly in a browser, with no server or dependencies required, and the data is embedded in the file as JSON.

The answer to the board member's question is no. These dashboards are point-in-time snapshots, so gifts that arrive after the file is built will not appear in it. For real-time dashboards, the skill suggests considering a connection to a BI (business intelligence) tool instead.